Noor manages a bicycle repair shop and is refining a skill on Claude.ai that writes repair estimates. She likes numbers, so she asks for a score proving the skill helps, plus a side-by-side judgment of two outputs without knowing which is which.

On Claude.ai, the skill-creator skill from Anthropic's anthropics/claude-plugins-official repository tells Claude to skip both. Quantitative benchmarking relies on baseline comparisons, and the skill says those aren't meaningful without subagents, which Claude.ai doesn't have. Blind comparison, an A/B comparison between two outputs, requires subagents, so it is skipped as well.

What replaces them is qualitative feedback from the user. Noor reads the test outputs, says what she would change, and Claude improves the skill, reruns the test cases and asks for her feedback again.